The `.env` variable `CMA_PUBLISH_ADDRESS` moves the published API port of the Docker Compose stack for self-hosted Claude Managed Agents. Without it, the stack publishes port 8400 on `127.0.0.1`, the Docker host's loopback address. Set the variable when the port has to be published on another address. Run the stack on Docker Engine 28.3.3 or later, because under some earlier releases a port published on loopback can be reached by machines on the host's local network.